An operations lead at a payments startup has three requests in one afternoon: explain what happened inside a confusing transfer, add a transaction from a block explorer link to the books, and connect the company's accounting system. All of them involve transactions or accounting, and she wonders whether the invoice matching tool covers them.

It does not. The description of the `tres-invoice-bill-matching` skill, in the TRES Finance plugin for Claude Code, restricts it to explicit matching or closing of invoices and bills, and names a different TRES skill for each neighbouring task. General transaction explanations go to `tres-tx-story`. Ingesting an explorer link into the ledger goes to `tres-explorer-tx-to-ledger`. Setting up the connection to an ERP (an accounting system such as Xero, QuickBooks Online or NetSuite) goes to `tres-settings-management`.